A recruiting platform wants to apologize to one staffing agency by covering a day of its résumé screening. The shortcut looks simple: keep sending calls with the agency's credential and flip the payer setting to the platform. The Claude API rejects the calls.

Under linked billing, the Claude Platform OAuth beta where customers' Claude organizations pay for your app's requests, a customer's access token can't be paired with billing yourself. Setting `bill_to: "self"` in `billing_policy` on such a request returns `400 invalid_request_error` with no error code.

Switch credentials for the gifted calls: send them as your operator service account, the service account that operates your OAuth app. Include the `user-profiles-billing-2026-10-01` beta header whenever `billing_policy` is sent. If Anthropic has limited your organization to billing customers, it can't pay for requests itself, so this gesture isn't available.